**Q: My company uses Claude for Work. Can I take part in Anthropic Interviewer from that account, or call it through the API?**

Not at present. Anthropic Interviewer is a research survey tool, and it runs on three Claude plans: Free, Pro and Max. Anthropic's commercial products, such as Claude for Work and the Anthropic API, do not currently offer it. That means both routes you mention are closed for now, the workplace account and the API alike. A paid subscription is not the deciding factor, since Claude Free is on the list next to Claude Pro and Claude Max, while Claude for Work is outside it.